A sevenfold return on a first year of AI spending is the headline figure in the Claude customer case study on Cox Communications, dated June 29, 2026. Alongside that 7x ROI, the broadband provider was reported to get to market 55% faster, to run campaigns with 40% higher efficiency, and to see an early indication that its business-to-business marketing conversion had risen by 2 points. The case study credits these outcomes to Cox's work with Claude.